An office manager signs for an envelope and finds that the papers inside come from a grand jury. She forwards them to the company's legal operations lead, who wants the usual scope analysis and compliance plan. The subpoena-triage skill in Anthropic's claude-for-legal repository, part of the litigation-legal plugin, will not supply them, because grand jury subpoenas are outside its triage scope. The skill first reads the subpoena and classifies it as third-party-docs, third-party-depo, party, CID or grand-jury. When the classification is grand jury, it tells Claude to stop, skip the standard triage and flag the matter for escalation according to the plugin's configuration file at `~/.claude/plugins/config/claude-for-legal/litigation-legal/CLAUDE.md`. The legal operations lead receives an escalation flag instead of an objections framework, compliance plan or deadline calendar.